The inline session runner in the Claude Console tests a Claude Managed Agents agent on the page where it was configured. After configuring the agent, a developer starts a test session directly, sends messages and watches the event stream. No navigation away from the page is needed. It is the fastest way to check that the system prompt and tool selection produce the expected behavior. Managed Agents is in beta.